**Decision guide: what to do when an MCP stdio connection ends**

Under the stdio transport of the Model Context Protocol (MCP), specification version 2026-07-28, the server is a child process of the client. The right action at the end of a connection depends on who is ending it and on what channel is in use.

**The client is finished with the server.** It SHOULD close the input stream to the child process and then wait for the server to exit. Forcible termination comes last and applies only when the server has not exited within a reasonable time.

**The server wants to stop.** It MAY start the shutdown itself. To do so, it closes its output stream to the client and exits.

**The server process died unexpectedly.** The client SHOULD restart it. Requests that were in flight are lost, and since the protocol is stateless the client can retry them against the new process. Any `subscriptions/listen` stream that was active must be re-established after the restart.

**The server is reached over TCP, a Unix domain socket, or a similar byte stream.** The stdio wire format of one newline-delimited JSON-RPC message per line works there unchanged, and a custom transport SHOULD keep that framing along with the stdio message rules. Shutdown by closing the stream and process restart are subprocess-specific, however, as are launch and `stderr`. Those four aspects need equivalents suited to the channel.